Each entry in the `configs` list of the Claude Managed Agents toolset `agent_toolset_20260401` pairs a tool's `name` with an `enabled` flag, which turns that individual tool on or off. For `web_fetch` and `web_search`, the flag should be true only when the job as described needs the web. An agent with a general-purpose or open-ended job keeps both disabled, as in this Python toolset definition:

```python
{
    "type": "agent_toolset_20260401",
    "default_config": {"enabled": True, "permission_policy": {"type": "auto"}},
    "configs": [
        {"name": "web_fetch", "enabled": False},
        {"name": "web_search", "enabled": False},
    ],
}
```